A team wants its Claude Enterprise MCP tunnel to keep serving when a cluster stops, so it deploys the tunnel stack to a pair of clusters and uses a setup token for both installs. Later it plans to replace a certificate authority (CA) and finds that the tunnel is already full. Each of those installs added a CA, and together they used up the two-CA limit. Had the team shared its own CA between the clusters, room for the replacement would have remained.